**Precedence of Resumable Messages refusal rules**

Resumable Messages, in beta on the Claude API under the header `resumption-2026-10-08`, has its own rules for refusals and fallback. For a request that enables the feature, those rules override the general refusals and fallback rules at every point where the two differ. They come into play in two situations: at a `refusal` stop, and whenever the request uses server-side fallback.